A Go workload with a SPIFFE identity can authenticate to the Claude API without running spiffe-helper to maintain a token file. It supplies a function of type `func(ctx context.Context) (string, error)` that requests a JWT-SVID (the workload's signed identity token) for the audience `https://api.anthropic.com` and returns the string from `svid.Marshal()`. The object that fetches the token comes from go-spiffe's `workloadapi.NewJWTSource`.

```go
// imports: github.com/spiffe/go-spiffe/v2/workloadapi
//          github.com/spiffe/go-spiffe/v2/svid/jwtsvid
const audience = "https://api.anthropic.com"

ctx := context.Background()
source, err := workloadapi.NewJWTSource(ctx)
if err != nil {
	panic(err)
}
defer source.Close()

tokenProvider := func(ctx context.Context) (string, error) {
	svid, err := source.FetchJWTSVID(ctx, jwtsvid.Params{Audience: audience})
	if err != nil {
		return "", err
	}
	return svid.Marshal(), nil
}
```